Ken, a building inspector, starts signing in from Claude Desktop and lands on a Microsoft page titled "You cannot access this right now". Oddly, the login works for him in a different browser. His tenant administrator spends an hour searching the Claude for Government portal for a switch to fix it.

No such switch exists. Microsoft Entra ID shows that page when one of the agency's own Conditional Access policies blocks the sign-in, for example a policy limiting which browsers, devices, or locations can sign in. A browser restriction would explain why the page shows up in one browser and not another.

The refusal happens before the sign-in reaches Claude for Government, so nothing in Claude Desktop or the portal changes it. The case belongs with the agency's identity team, which can find the failed attempt in the identity provider's sign-in logs.